`endpoint.url_validation` is the Zoom webhook event that carries a URL validation challenge. The webhooks runbook in the partner-built Zoom plugin (Anthropic's knowledge-work-plugins repository) says that on `event = endpoint.url_validation`, the receiver should hash `payload.plainToken` with its webhook secret. It then returns both values exactly: the expected `plainToken` and the computed `encryptedToken`.